# Incident review: a mistyped Bedrock project ID

**Setup.** A team managed Claude Managed Agents resources on Amazon Bedrock with the Anthropic Terraform provider. Its provider block carried the three required arguments for that platform plus the optional `workspace_id`:

```hcl
provider "anthropic" {
  platform       = "bedrock"
  aws_region     = "us-east-1"
  aws_account_id = "123456789012"
  workspace_id   = "proj_01AbCdEf23GhIj"
}
```

**What happened.** During a cleanup, an engineer retyped `workspace_id` and dropped a character. The next run, which read an existing resource, stopped with `Cannot tell whether the resource exists`.

**Why the typo reached that point.** With `platform = "bedrock"`, `workspace_id` identifies an Amazon Bedrock project. Valid values are `default` or an ID beginning with `proj_`, and omitting the argument means `default`. The provider makes no check that the named project is real. It doesn't create a missing project either, just as it doesn't create IAM roles.

**What the message covers.** A run that reads or deletes a resource produces this error under either of two conditions: the project doesn't exist, or the AWS account lacks Claude Managed Agents in `aws_region`. In both cases Terraform keeps the resource in state.

**The rejected fix.** One teammate proposed `terraform state rm` to get past the error. That command is appropriate only when the resource is gone, and this resource still existed in the correctly named project.

**The fix.** The team inspected the two arguments that can cause the message. `aws_region` was unchanged and correct, and `workspace_id` held the typo. They restored the ID and ran the same command again.